**Decision guide: does the Speak AI plugin match the task?**

The Claude plugin marketplace on claude.com includes an entry called Speak AI, made by Speak AI. Its listing names five jobs, all done through MCP (the Model Context Protocol). The questions below match a need to one of those jobs.

*Is the goal to find where something appears in a transcript?* Searching transcripts is the first capability the Speak AI listing names.

*Is a shorter account of a meeting needed?* Summarizing meetings is on the list as well.

*Is the aim to capture someone's words as a quotation?* The plugin is described as able to extract quotes.

*Is a clip wanted?* Creating clips is another listed function.

*Does the work involve looking after Speak AI media?* Managing that media is the fifth and last item in the description.

A yes to any of these questions means the task falls within what the marketplace entry advertises for the plugin. Anyone who wants to inspect the plugin before installing it can follow the "View source" link on its marketplace page, https://claude.com/marketplace/plugins/speakai, which also identifies Speak AI as the maker.